Say your service sent a refresh request for a customer's OAuth tokens and the answer never arrived. Claude Platform Linked billing (beta) permits a single resend of the same token, provided it happens within 30 seconds of the first use. A resend more than 30 seconds after the first use ends the customer's connection and forces you to link them again. Apart from that one repeat, each refresh token works once.